The troubleshooting checklist in the Zoom plugin's rest-api skill, part of Anthropic's knowledge-work-plugins repository, includes two diagnostic items among the questions to ask first when a Zoom REST API call fails. One is the exact error, made up of the HTTP status together with the Zoom error `code` and `message`. The other is the list of scopes, meaning the OAuth permissions, currently on the token, and whether those scopes match the endpoint being called.